"Expand coverage and depth" is a follow-up that Claude Academy suggests once Claude has produced a company newsletter artifact. The user tells Claude to include more channels in its search and to create a corresponding section for each. The sample wording is: "Turn this artifact into a complete online publication with clickable sections and full articles. Give each department its own section with more in-depth analysis, charts, pull quotes, and context."